Single sign-on for a self-hosted Claude Managed Agents server includes a login that runs from a terminal. A developer authenticates through the organization's OpenID Connect (OIDC) identity provider and afterward uses the `ant` CLI under their own identity. The work is divided. The administrator registers an application in the provider and adds it to the issuer entry, which is the provider's block under `auth.issuers` in the server's settings file. Each developer then logs in and points the `ant` CLI at the server.